Finding the winning version of a Claude app after several eval-scored rounds (a hillclimb) takes one look at the start of the results on a page written in addition to `report.html`, because the best is marked there. Each version tried, called a variant, is described by a one-line change and followed by its held-out score with interval, its train score, and the hillclimb status table's guardrail and cost columns. Those rows make up the variant table.